An "undelete" button is on the wish list for an internal tool at a translation bureau that uses Claude Enterprise. Translators sometimes clear old chats in claude.ai and later miss the glossaries worked out in them. The developer hopes to fetch a chat back on demand.

The Claude Compliance API cannot do that. Four kinds of removed content are unrecoverable through it: chats that users deleted in claude.ai, deleted remote sessions (those that run in the cloud), content hard-deleted through the Compliance API itself, and content removed by the organization's retention policy.

The button can only work from a copy made earlier. The developer schedules an export that reads message bodies and file contents through the chat, message, and file endpoints, using a Compliance Access Key with the `read:compliance_user_data` scope. Anything deleted before the export reaches it stays gone.